**Q: Any side effects of setting `autoUpdaterEnforcementHours` in Claude Desktop, beyond the shorter deadline?**

There are two. The key shortens the 72-hour window after which Claude Desktop restarts itself to install a downloaded update, and setting it also changes these behaviors:

- **The restart doesn't wait for a pause.** It happens as soon as the window ends, without waiting for a break in user activity. It does still wait while Claude is working on a task or the update server gives no answer.
- **The network wait is skipped.** On a Low Data or metered network, an automatic update otherwise waits up to 12 hours. With the key set, it skips that wait.

The key takes 1 to 72 hours, and values above 72 are rejected.